A graphic designer wants Claude Code to help with her portfolio site and runs the installer on the Mac she has owned for years. The terminal prints something she can't interpret:

```text
dyld: Symbol not found: _ubrk_clone
  Referenced from: claude-darwin-x64 (which was built for Mac OS X 13.0)
  Expected in: /usr/lib/libicucore.A.dylib
```

During a Claude Code installation on macOS, `dyld: Symbol not found`, `dyld: cannot load`, and `Abort trap: 6` all mean that the binary is incompatible with the macOS version or the hardware. Her message references `libicucore`, which narrows it down: her macOS version is older than the binary supports. The loader can report the same problem by rejecting the binary's load commands, and this form also means macOS is too old:

```text
dyld: cannot load 'claude-2.1.42-darwin-x64' (load command 0x80000034 is unknown)
Abort trap: 6
```

Claude Code requires macOS 13.0 or later, so she needs to update macOS.